**Blocking a retry that would restart a response**

After a Claude API refusal, a fallback credit (beta) token can require the retry to continue from the partial output. A retry might ignore this and send no partial output. A developer who wants that mistake caught needs the redemption mode that answers with a 400 error, which is `strict`. Under the alternative the request goes through, so its server tools execute again and appear on the bill again. That more permissive mode is called `best_effort`.